**Q: I'm hand-writing a macOS profile for Claude Desktop gateway SSO with Okta. Do I add `inferenceGatewayOidc.clientId`, `inferenceGatewayOidc.issuer` and so on as individual keys?**

No. `inferenceGatewayOidc` is a single MDM key, and its value is a JSON string that holds all the fields. Separate dotted keys like `inferenceGatewayOidc.clientId` are the wrong format. In a macOS `.mobileconfig` payload, the Okta settings look like this:

```xml
<key>inferenceCredentialKind</key>
<string>interactive</string>
<key>inferenceGatewayOidc</key>
<string>{"issuer":"https://YOUR_ORG.okta.com","clientId":"YOUR_CLIENT_ID","redirectPort":53180}</string>
```

Replace the placeholders with your Okta values, and match `redirectPort` to the port you registered in Okta. You can also avoid writing the JSON by hand, because the in-app **Export** in Claude Desktop produces the correct format automatically.